**Signing in to Claude Desktop on 3P through your own identity provider**

Claude Desktop on 3P can authenticate users against an organization's OpenID Connect (OIDC) identity provider. The managed-configuration key for this is `inferenceIdpOidc`, an object that the app labels "Identity provider (OIDC)" and that exists from version 2.7032.0. It is used when `inferenceCredentialKind` is `external-idp`. The user's token then goes to the organization's gateway, proxy, or server as the Bearer credential. That receiver has to check the token's audience, the `aud` claim. Without the check, any token from the tenant is accepted.

Only one attribute of the object is required. `clientId` holds the OAuth client ID of the desktop app's registration at the provider, and that registration is a public client that uses PKCE. The provider can be located in two ways. One is `issuer`, an HTTPS issuer that offers OIDC discovery. The other is the pair `authorizationUrl` and `tokenUrl`, two HTTPS endpoints that are used when no issuer is set. An `issuer` value is the discovery URL with `/.well-known/openid-configuration` removed, and it ends with a slash if the `issuer` in the discovery document does.

A companion enum, `inferenceIdpAuthFlow` ("Identity provider sign-in flow", also from 2.7032.0), picks how sign-in runs. The default, `browser`, uses the system browser and needs `http://127.0.0.1:<port>/callback` registered as a redirect URI (`http://127.0.0.1/callback` for Entra). The alternative, `broker`, uses the operating system's Microsoft Entra broker.

How the value is delivered matters, because `inferenceIdpOidc` requires consent. When a bootstrap server supplies it, it applies only once the user approves, unless machine-scoped device management set that server's address. The `trustBootstrapDelivery` key overrides this default. No approval is needed for a value placed in an MDM profile, the local configuration file or the Enterprise Admin Console.